**Decision Guide: Matching a Seller's Request to a Skill in Bulk Edit Listings for Etsy**

The Bulk Edit Listings for Etsy plugin for Claude ships six skills: bulk-edit-prices, bulk-edit-tags, bulk-edit-attributes, change-shipping-profile, schedule-bulk-edit and undo-bulk-edit. The questions below sort three common situations.

**Is the request about postage?** Choose change-shipping-profile. It moves several Etsy listings to a different delivery profile, and it displays the rates buyers will pay before the move. It fits a seller who wants to change shipping, switch the shipping profile or fix postage on many listings.

**Are listings in the wrong category, or missing descriptive details?** Choose bulk-edit-attributes. Category, colour, occasion and holiday can each be set on many listings together, and the skill gives a preview and asks for approval. Filling in attributes in bulk and moving listings to another category are both among its intended uses.

**Has a bulk change already gone wrong?** Choose undo-bulk-edit. This skill reverses a bulk edit and restores the old prices, tags or materials. The cues for it are a seller saying undo, revert or go back, or saying that a bulk change was a mistake.

Note that the first two choices both involve moving listings, to different destinations. A move to another category is an attribute edit, and a move to another delivery profile is a shipping edit.